Where's the switch? The admin of a manual-lookup assistant for lab-equipment distributors has clicked through several menus searching for the place to enable customer protections on an existing workspace.

It's on that workspace's **Data retention** page in the Claude Console. There he selects **Enterprise Frontier Safeguards** (EFS), picks his bucket for both storage settings, adds his key if he uses one, and saves. Should the page ask about end users, he answers as he would when creating an EFS workspace.

Saving has a permanent side effect: turning on EFS also turns on Access Transparency, the Compliance API record of Anthropic personnel's access to your data, for that workspace. These steps exclude the Default Workspace and workspaces on Legacy zero data retention, and a workspace linked to one customer has its own rules. A workspace with traffic needs approved user profiles first.